An MCP gateway is a single governed route between an agent and the MCP servers through which it reaches company systems. Anthropic's article "Don't let infrastructure slow down your agent build" (December 14, 2026) describes what happens without one. Every system becomes a separate integration with a separate approval, and each directly connected server needs its own credential, security review and audit log. No single place controls which data the agent can reach, so moving from historical data in evals to live data in production means reconfiguring each connection separately.